**The prompt hasn't come back, and `--force` looks tempting**

An SRE at a fitness-tracking company is removing the sandbox pod of a workout-planning agent on self-hosted Claude Managed Agents, running on Kubernetes. `SANDBOX` holds the sandbox's name and `POD` the pod's name where it differs:

```bash
kubectl -n cma delete pod "${POD:-${SANDBOX:?}}" --grace-period=1
```

The terminal shows `deleted` and then hangs. `kubectl` prints that word before the pod has stopped, so the old pod can run until the command returns. A replacement pod can also start. Adding `--force` would hide the pod and leave it running.

Press Ctrl+C, which leaves the delete in effect. Then pick up the `Terminating`-pod procedure at the step that kills the processes, with `${POD:-$SANDBOX}` as the pod's name:

```bash
kubectl -n cma exec "${POD:-$SANDBOX}" -c worker -- \
  /bin/sh -c 'kill -KILL -1'
```

Next, check that the pod no longer shows `Terminating`, force-stop the work item, and replace credentials.